A mobile developer gave a script his own GitHub token in the `Authorization` header and asked Claude in Slack to run it. The call acted with the session's GitHub access rather than his.

His Claude Tag session runs in a self-hosted environment behind a self-hosted Agent Proxy (public beta) and uses Anthropic-managed git, where Anthropic makes the session's GitHub requests. The proxy relays those requests to Anthropic, including ones from tools other than git that trust its interception certificate authority. It removes `Authorization`, `Proxy-Authorization`, and any headers it's set to remove, so his token wasn't used; the request ran on the session's Anthropic-managed git access.

Anthropic receives cookies, tokens in the query string, the body of each relayed request, and GitHub's response. Values in a query string or body aren't removed, so moving his token there would send it to Anthropic.